The reels-creative-experiment skill, included in the Claude marketplace plugin Instagram Reels Skills - Automations.app, plans creative tests for Instagram Reels. Each test is a bounded comparison of hooks, pacing, format or CTA, meaning call to action. The skill bases the comparison on matched evidence and on decision rules that are agreed in advance.